Priya maintains an internal archive tool and has been asked to store the full back-and-forth of one remote Claude session: what the person asked, what the assistant answered, and which tools it called along the way. She already has the session's identifier, which starts with `cse_`.

The Compliance API, part of the Claude API, has an endpoint for this. She puts the identifier in the path parameter `claude_remote_session_id`:

```
GET /v1/compliance/apps/sessions/remote/{claude_remote_session_id}/messages
```

The response is that one remote session's transcript: user prompts, assistant responses, and tool calls with their results. Priya should tell the archive's readers about two gaps. The transcript contains no thinking blocks, and it contains no images, so an image that appeared in the session will not be in what she stores.